Designers from agencies and large companies buy typefaces at a font marketplace. Its developer notices that accounts created through a Claude login have no password and no other way back to their purchased licenses.

That gap needs closing. Signing in with Claude, a beta feature of Claude Platform, isn't available to everyone: some people in Claude Enterprise organizations can't sign in with Claude. This holds even for people who signed up that way earlier, so a successful registration doesn't guarantee that the same route works later. Every account should have another way to log in. The developer keeps the Claude sign-in button as one option and makes sure that each buyer, including those who first arrived through Claude, also has a second login method.